**What decides whether Claude takes another turn**

Not yet met, met, and impossible are the three verdicts that govern a Claude Code goal, and each arrives with a brief reason. They come from the small fast model you have configured, which receives two inputs at the end of each of Claude's turns: the goal's condition and the conversation up to that point. The underlying mechanism is a session-scoped, prompt-based Stop hook, and the command that wraps it for you is `/goal`.